A risky change proposed for a client who explicitly stated a low risk tolerance is a mismatch worth flagging, and so is a life event suggesting the investment policy statement (IPS) may be stale. Claude looks for these by comparing potential changes with the IPS on file and with insights from a connected meeting-intelligence tool, for example Zocks, then places each flag beside the change concerned. Such a tool supplies sentiment and context only and is never the book of record for the portfolio. This check belongs to portfolio-rebalance-review, a skill in Anthropic's Claude for Financial Advisors plugin.